**My Console says "Account managed by AWS". Do I follow the normal AWS KMS steps?**

*I've been asked to set up our own encryption key for Claude. It's an AWS key, so I figured the general AWS KMS instructions apply.*

They aren't the ones for you. When the Claude Console sidebar displays **Account managed by AWS**, use the instructions written for Claude Platform on AWS. That product does use AWS KMS keys for customer-managed encryption keys (CMEK), the feature in which Anthropic encrypts certain data at rest with a key you hold. Its setup is described separately, though. The general AWS KMS instructions are meant for Claude Platform and Claude Enterprise.